**Gusto `update_payroll`: values replace**

`update_payroll` is the Gusto tool for editing a payroll, and the connector notes in Anthropic's small-business plugin warn that its values replace existing ones. This sets the hours to 45 and does not add 45:

```
hours: "45"
```

It is a partial update, so omitted employees and lines are left alone. The plugin tells Claude to call `get_payroll` first, always, then compute the total from the current value and show the change, such as "40 → 45", before calling. `update_payroll` cannot submit a payroll. Submission is `run_payroll`, which the plugin never calls.